Someone planning to use a Mythos model for reasoning between tool calls on Claude Platform on AWS will not find one listed. The fourteen available choices, in Managed Agents and the Messages API alike, are Claude Haiku 5.5; Sonnet 4.6, 5, 5.5 and 5.6; Opus 4.6, 4.7, 4.8, 5, 5.5 and 5.6; and Fable 5, 5.1 and 5.2. A Messages API beta adds Claude Haiku 4.5 and Claude Opus 4.5, which need the deprecated extended thinking for interleaved thinking.